**Does a new Managed Agents memory store have to start empty, with the agent filling it over time?**

It can start empty, but you can also seed it. Seeding is optional and pre-loads reference material before any Claude Managed Agents session runs. In Python, pass the store ID as the first positional argument:

```python
client.beta.memory_stores.memories.create(
    store.id,
    path="/formatting_standards.md",
    content="All reports use GAAP formatting. Dates are ISO-8601...",
)
```

The call never overwrites. If a memory already exists at that `path`, you get a `409` with `memory_path_conflict_error`, and the error carries the `conflicting_memory_id` of the memory that is in the way.

Memory stores are in public beta, and the SDK sets the `agent-memory-2026-07-22` header on this call automatically. Keep credentials, API keys and tokens out of seeded content, because memories are returned verbatim into later sessions.